**One listing call gives full skill metadata**

After listing skills from a Model Context Protocol (MCP) server with the Skills extension, a client has no need for a `skills/get` call to learn more metadata. The location of `SKILL.md`, for instance `skill://code-review/SKILL.md`, is already in `uri`. Every YAML frontmatter field, `name` and `description` among them, arrives unmodified in `frontmatter`. The full manifest of files comes in `resources`, which reads `"dynamic"` instead when the content is generated. Together these make up a complete `skills/list` entry.